To work with captions or live transcription, a Windows application using the Zoom Meeting SDK needs the caption controller, whose type is `IClosedCaptionController`. That object comes from the meeting service interface, `IMeetingService`. As the Zoom plugin's captions guide in Anthropic's knowledge-work-plugins repository shows, the application obtains it by calling this method on `IMeetingService`:

```
GetMeetingClosedCaptionController()
```